**Reply to a migration ticket: does our model change affect thinking across tool calls?**

You asked whether our agent, patterned on Anthropic's tutorial "Build an agent that thinks across tool calls," can move off claude-opus-4-6, and whether a platform move is possible at the same time. The feature lets Claude reason between tool calls and carry that reasoning from turn to turn.

**Current model.** claude-opus-4-6 is supported. Its 4.x companions on the tutorial's list are claude-opus-4-8, claude-opus-4-7, claude-opus-4-5-20251101, claude-sonnet-4-6 and claude-haiku-4-5-20251001.

**Possible targets.** The rest of the supported list, grouped by family:

- Opus: claude-opus-5, claude-opus-5-5, claude-opus-5-6
- Sonnet: claude-sonnet-5, claude-sonnet-5-5, claude-sonnet-5-6
- Haiku: claude-haiku-5-5
- Fable: claude-fable-5, claude-fable-5-1, claude-fable-5-2
- Mythos: claude-mythos-5, claude-mythos-5-1, claude-mythos-5-2, claude-mythos-preview

To mirror the tutorial's Python code exactly, pick the values it passes to `client.messages.create`, which are `model="claude-opus-5-6"` and `max_tokens=16000`.

**Platforms.** The feature's status is stable overall, and it is marked stable in each of these places:

- Claude API
- Claude Platform on AWS
- Amazon Bedrock
- Amazon Bedrock (bedrock-runtime)
- Claude Models on Google Cloud (Anthropic managed)
- Claude Models on Google Cloud (Google managed)
- Microsoft Foundry

**Data retention.** The feature qualifies for zero data retention (ZDR), with the exception that restrictions apply to Covered Models.

Both the model we run today and claude-opus-5-6 are on the supported list, so please add the target platform to the ticket and check it against the seven entries above.